**`anthropic.types.beta`: input types for computer tools**

`anthropic.types.beta` supplies the input types that a Python driver for Claude's beta computer toolset uses, one for each tool method. The base class, the call context, and the result types are in a separate module, `anthropic.tools.computer`. Every tool method takes `self`, then `context: BetaToolsetCallContext`, then `input`.

```python
from anthropic.tools.computer import (
    BetaAbstractComputerToolset20260801,
    BetaComputerCursorPositionResult,
    BetaScreenshotResult,
    BetaToolsetCallContext,
)
from anthropic.types.beta import (
    BetaComputerCursorPositionInput,
    BetaComputerKeyInput,
    BetaComputerLeftClickInput,
    BetaComputerScreenshotInput,
    BetaComputerTypeInput,
)
```